**A teammate suggested adding BM25 to our retrieval pipeline. What is it, and would it replace our embeddings?**

BM25 stands for Best Match 25, and it is a popular algorithm for lexical search in RAG systems. Lexical search matches the literal terms of a query using classic text search, whereas semantic search uses embeddings to match meaning. In the approach taught by Anthropic's Claude Academy course "Building with the Claude API", BM25 does not replace embeddings. You keep semantic search and run BM25 next to it, then merge the results, so that exact term matches the semantic side might miss, such as an incident ID like "INC-2023-Q4-011", still get retrieved.